**How much of Claude's image budget does a picture use?**

Divide the width by 28 and round up, do the same for the height, then multiply the two results. A chart of 1325×777 pixels spans 48 patches across and 28 patches down, which gives 1344. That figure is the image's cost in visual tokens, the measure Claude applies to images at a rate of one token for every patch of 28 by 28 pixels. In Python, the formula is:

```python
import math

tokens = math.ceil(1325 / 28) * math.ceil(777 / 28)  # 48 * 28 = 1344
```